**Can I see which step is slow in a mixed MCP Inspector load test?**

*Running `--load-scenario` with a tool, a resource and a prompt. Is latency reported per step or lumped together? And what would a p99 threshold apply to?*

You get both views. The summary keeps its totals at the top level, covering the whole mix, and thresholds such as `--load-max-p99` judge those totals rather than an individual step. It also adds a `steps` array. Each entry gives the step's `name`, `method`, `target` and `weight`, followed by the same counts, rates, latencies and messages as the totals, computed for that step alone. Compare the latencies across the `steps` entries to find the slow one.